**True or false: five claims about the Claude Platform in June 2026**

**1. Claude Mythos 5 was open to every customer at launch.** False. On June 9, 2026, Claude Mythos 5 (`claude-mythos-5`) went to Project Glasswing participants. The model open to all customers was Claude Fable 5 (`claude-fable-5`), then Anthropic's most capable in that group. Both offered 1M tokens of context by default, 128k max output tokens, and always-on adaptive thinking. Claude Fable 5 required 30-day data retention, and zero data retention was not an option for it.

**2. The Swift package runs Claude on the device.** False. The package, released in beta on June 9, 2026, adds Claude to Apple's Foundation Models framework as a server-side `LanguageModel`. It shares the `LanguageModelSession` API with Apple's on-device model on iOS 27, macOS 27, visionOS 27, and watchOS 27 (beta).

**3. Claude Opus 4.1 was retired on June 5, 2026.** False. That date was the deprecation announcement for `claude-opus-4-1-20250805`. Retirement on the Claude API was scheduled for August 5, 2026, and the recommended replacement was Claude Opus 4.8.

**4. `code_execution_20260521` tells Claude how long a cell may run.** True. This code execution tool version, released on June 11, 2026, states the 90-second per-cell limit in the tool description so that Claude can budget long-running cells. It needs no beta header.

**5. The Compliance API Activity Feed reached Claude Platform on AWS.** True. `GET /v1/compliance/activities` became available there on June 9, 2026, and the IAM action that authorizes it is `ListComplianceActivities`.